A product manager at an insurer watched his developers get a working agent demo running within a week, and he wonders why the launch still looks far off. Anthropic's forward deployed engineering (FDE) team describes this gap in "How Anthropic's engineers turn ideas into AI agents" (December 7, 2026). An enterprise team can build a working prototype in days, the team says, but in its experience production takes much longer, especially in regulated industries. Most of that time goes to the work around the agent rather than the agent itself. The team gives three examples of what a working team needs: access to the systems the agent reads from and writes to, time from subject matter experts to review whether its outputs are right, and sign-off from the risk and compliance stakeholders who own the outcome if something goes wrong.